A member of a Claude Enterprise organization on usage-based billing can be stopped with room left under their personal limit, if all the shared amounts available to them are used up. The reverse also holds: reaching their own limit stops them even while the shared pot has money left. Both outcomes follow because usage is counted against the two at once. The shared monthly amount that a group draws from together is called a pooled group budget.